Looking up a chain of title, a cited mark's history, class relationships or a fame profile maps to four tools: `get_chain_of_title`, `get_cited_mark_history`, `get_class_relationships` and `get_fame_profile`. Correspondent lookups use `get_correspondent_marks` and `get_correspondent_specialization`, while client lookups use `get_client_portfolios` and `get_client_ttab_activity` (TTAB is the Trademark Trial and Appeal Board). These eight are among the lookup tools of GleanMark, a U.S. trademark plugin listed in the Claude marketplace.